**List Message Batches on Claude Platform on AWS**

On Claude Platform on AWS, List Message Batches is reached at the regional host `aws-external-anthropic.$AWS_REGION.api.aws` with the path `/v1/messages/batches`. The curl request is signed with AWS SigV4 through `--aws-sigv4`, and it passes the AWS access key ID and secret access key through `--user`. It sends the session token in `x-amz-security-token` and the workspace ID in `anthropic-workspace-id`.

```bash
curl https://aws-external-anthropic.$AWS_REGION.api.aws/v1/messages/batches \
    -H 'anthropic-version: 2026-10-21' \
    --aws-sigv4 "aws:amz:$AWS_REGION:aws-external-anthropic" \
    --user "$AWS_ACCESS_KEY_ID:$AWS_SECRET_ACCESS_KEY" \
    -H "x-amz-security-token: $AWS_SESSION_TOKEN" \
    -H "anthropic-workspace-id: $ANTHROPIC_AWS_WORKSPACE_ID"
```